**Q: I added `gmail.mcp.claude.com` as an MCP server in Claude Code and tried to sign in. Why won't the login start?**

That URL belongs to an Anthropic-hosted connector host that authenticates through a third-party identity provider, and such servers don't support a local OAuth sign-in from Claude Code. These hosts include `microsoft365.mcp.claude.com`, `gmail.mcp.claude.com`, and `gcal.mcp.claude.com`. Start a sign-in for a server pointing at one of them, either in the `/mcp` panel or with `claude mcp login`, and you'll see:

```text
"gmail" is Anthropic-hosted and doesn't support local OAuth. Connect it via Settings → Connectors on claude.ai (requires `claude auth login`), then it'll be available here automatically.
```

The service is meant to be connected as a claude.ai connector, after you delete your own entry with `claude mcp remove <name>`.